**Finding where budget pressure really lands**

Organizations rarely cut every category in proportion, so an even cut can hide which area would take the hit. Fixing one category and spreading the shortfall over the others reveals it. In Claude chat this is a redraw with a constraint, requested with words like "Rerun Scenario A but hold fundraising at the current dollar amount." Claude's scenario chart may also offer follow-up buttons for this, for instance holding fundraising flat or showing a two-year taper.